A drone mapping firm wants its Claude agent to crunch survey files on the firm's own servers, where its processing software is already installed. The agent also keeps notes between jobs, and the developer assumes those notes will live on the same servers.

Self-hosted sandboxes in Claude Managed Agents fit the first goal. With them, tool execution and the sandbox filesystem stay on infrastructure the customer controls, so the agent's tools work on the survey files there.

The assumption about notes is wrong if they are kept in a memory store attached to the session. The contents of attached memory stores remain stored by Anthropic and are copied to the sandbox for the session. The firm's servers hold a session copy, not the stored original. Model inference is governed separately, by `inference_geo` in the agent's model configuration or the workspace default.